**Comparison: `assetClass`, `assetBalance` and `organizationBalance` in TRES Finance cost basis work**

The tres-cost-basis skill in the TRES Finance plugin for Claude Code mentions three GraphQL queries with similar names and treats each differently.

**`assetClass`** is a lookup. Recalculating cost basis for specific assets requires their asset class IDs, and this query lists them with a symbol and name:

```graphql
query AssetClasses($limit: Int) {
  assetClass(limit: $limit) {
    results { id symbol name }
  }
}
```

**`assetBalance`** has two uses. The skill names it as the other query for finding asset class IDs, and it is the query for viewing cost basis results per asset-wallet pair. It returns per-wallet asset rows, each with a nested `costBasis` field from `FifoCostBasisQuery`.

**`organizationBalance`** is the query the skill tells Claude not to use for those results.

Within an `assetBalance` row there is a second comparison, between shortcuts and detail. Two top-level fields give quick totals: `assetFifoCostBasis` for the pair's total cost basis and `totalProfitLoss` for total realized profit and loss. The nested `costBasis` object carries the full detail, and its value is null if cost basis has not been calculated.

That object also describes current holdings. `totalRunningInventoryQuantity` is the current inventory quantity, `runningBalance` is the running token balance, and `costBasis` / `totalCost` is the total cost of current inventory.